**Q: Happier users are nice, but did Gamma's move to Claude change anything on the business side?**

It did, according to co-founder Jon Noronha. After an A/B test (a side-by-side comparison) of Claude 3 Haiku against Gamma's existing model came out positive, the AI presentation company quickly shipped the new version of its app to production. In Anthropic's customer story, Noronha links user sentiment to paid conversions: "Claude has driven 30% improvement in user satisfaction, which has translated into a 20% improvement in our free-to-pay conversion rate." That rate measures how many free users go on to become paying users.